When Claude Code recommends installing a marketplace's plugin, either in a spinner tip or as a pinned item heading the `/plugin` **Discover** tab, two pieces are involved. The plugin's marketplace entry has a `relevance` declaration, which is where the suggestion comes from, and an organization has named that marketplace as one whose plugins may be suggested. The key that holds those names is `pluginSuggestionMarketplaces`, and it belongs in managed settings, the ones an organization deploys. Built-in tips for Anthropic's own plugins can appear regardless of what the key contains.